**Where Claude Tag page comments go**

In Claude Tag, a comment sent to Claude on a published page is delivered to the Claude session behind the Slack thread that published the page. This applies to pages published from a channel or a thread in a channel, and it holds even if the thread has been quiet for a while. Comments are sent with **Send to Claude** or an `@claude` mention. Claude's answer can appear in the comment thread on the page, in the Slack thread, or in both places.